# Decision Guide: Win32, WinForms or WPF for the Zoom Video SDK for Windows

The Zoom Video SDK for Windows is a C++ library, so a .NET application reaches it through a C++/CLI wrapper, a layer for native-to-.NET interop. The `video-sdk/windows` skill in the partner-built Zoom plugin for Claude describes three UI framework options.

| Framework | SDK access | Video path |
|---|---|---|
| Win32 native | Direct SDK usage | Canvas API (labeled best performance) |
| WinForms (.NET) | C++/CLI wrapper | Raw Data Pipe |
| WPF (.NET) | C++/CLI wrapper | BitmapSource conversion |

**If performance decides the choice,** Win32 native is the option the skill marks "best performance."

**If you build in WinForms,** note that this option uses the Raw Data Pipe. The skill's troubleshooting table blames the Raw Data Pipe for video artifacts and tearing, and its fix is switching to the Canvas API.

**If your app converts YUV frames,** watch the thread that does the work. Conversion on the UI thread is the skill's listed cause of poor performance. Either use the Canvas API or hand the conversion to a worker thread.

**If you choose either .NET framework,** you need the wrapper. The skill links a guide of 8 patterns that apply to wrapping any native library:

1. Basic wrapper structure
2. Opaque `void*` pointers that hide native types
3. `gcroot` callbacks for native-to-managed events
4. Destructor and finalizer cleanup (`IDisposable`)
5. String conversion between `String^` and `wstring`/`string`
6. Array and buffer conversion with `pin_ptr` and `Marshal::Copy`
7. Thread marshaling to the UI thread
8. `LockBits` for fast image conversion